Whether an implementer may support an authorization scenario that the Model Context Protocol (MCP) authorization specification does not define was a common question. The proposed answer was yes: the specification sets baseline requirements, and implementers may go beyond them. Alongside that statement, the specification's overview was to explain each authorization flow and the situations it fits. Both updates were called for in SEP-1046, created on 2025-07-23, which is preserved as a Final historical record and yields to the current MCP specification and changelog.